Lovable, an app building platform in the Claude Marketplace, takes a plain-language description as its starting point. The user describes what they want to build, and Lovable handles three things: the setup, the architecture and the code. Its listing presents this under the heading "Start creating instantly" and says the arrangement lets users focus on their vision.